Where does a workspace's Sealed Safety Data go after it exits Enterprise Frontier Safeguards (EFS, in beta) through the Admin API? New data goes to Anthropic-managed storage from the time the change takes effect, unless the workspace returns to Legacy Zero Data Retention (Legacy ZDR). The update that causes this exit, and that ends the use of your customer-owned bucket for that data, is setting `safeguards_storage` to type `internal`.